**The MCP Inspector in a development workflow**

The MCP Inspector, the browser-based tool in the Python SDK for the Model Context Protocol (MCP), can be used instead of writing separate test scripts or connecting a server to a full application. With it, a developer can:

- quickly iterate on tool implementations
- test edge cases and error conditions
- verify tool interactions and state management
- debug issues in real time

The immediate feedback helps catch issues early in development.